**Typical uses of Claude Code artifacts**

Artifacts are live pages that Claude Code publishes to claude.ai. You can ask Claude for one to:

- walk a reviewer through a pull request with annotated diffs
- render a dashboard from data the session already pulled
- lay out design or implementation options side by side
- keep an investigation timeline that fills in while a long task runs
- give a teammate a link instead of output pasted into Slack
- publish a status board that pulls fresh data through MCP connectors each time someone opens it